# The documentation layout of the Zoom plugin's REST API skill

`build-zoom-rest-api-app` is the Zoom REST API reference skill in the partner-built Zoom plugin, found in Anthropic's knowledge-work-plugins repository. Its documentation lives under `rest-api/` and is divided among four folders, each with a distinct job.

The `concepts/` folder holds core architectural concepts: API architecture, authentication flows and rate-limiting strategy. One of its files, `api-architecture.md`, deals with how the API is designed, including base URLs, regional endpoints, `me` keyword rules, Meeting ID versus UUID, double-encoding and time formats. The skill recommends learning this design before authentication is set up. Another file, `rate-limiting-strategy.md`, starts from the skill's description of Zoom REST API rate limits as plan-based, and it covers limits by plan, retry patterns and request queuing.

Complete working code goes in `examples/`. The five examples address the meeting lifecycle, user management, recording downloads via webhooks, a webhook server and GraphQL queries. The webhook example, `webhook-server.md`, is an Express.js server that demonstrates the three parts of webhook setup that the skill names: CRC validation, signature verification and event handling.

Problem solving belongs to `troubleshooting/`, which has two files. `common-errors.md` covers HTTP codes and a table of Zoom error codes, and `common-issues.md` covers rate limits, tokens and pagination pitfalls.

Last is `references/`, with 39 domain-specific reference files. Among them are `meetings.md` for meeting endpoints, `users.md` for user management endpoints and `rate-limits.md` for rate limit details.